# After the picture is read: what comes back, and how to get more than prose

Claude takes images as input alongside text, so one user message to the Messages API can hold a photo of a chessboard and the question "Whose position is stronger?" A natural follow-up is what kind of answer such a request produces.

A basic image request produces a regular assistant message with a `text` block. Anthropic's vision example sent one illustration and the question "What is in the above image?" to `claude-opus-5-6`. The reply, with its text shortened, looked like this:

```json
{
  "type": "message",
  "role": "assistant",
  "content": [
    {"type": "text", "text": "This image is a beautiful minimalist/flat-design illustration of a sunset landscape. ..."}
  ],
  "model": "claude-opus-5-6",
  "stop_reason": "end_turn",
  "usage": {"input_tokens": 1030, "output_tokens": 350}
}
```

That exchange consumed 1030 tokens of input, generated 350 tokens of output and stopped with `end_turn`. The description was free-form prose with bold headings and bullet lists, which suits a human reader.

Programs often need something else, and two other Claude features address those needs:

- **Machine-readable results.** Structured outputs make Claude's output guaranteed JSON that is validated against a schema. A chess app that stores each answer in fixed database columns has this need.
- **Information or actions outside the conversation.** Tool use lets a developer supply tools with which Claude calls external services and APIs while staying within the Messages API. The same app could expose its openings database as a tool.